**Q: I'm new to this and just want to remove a file from my terminal. Could you show me a curl command for the Claude API?**

Put the file's ID in the environment variable `FILE_ID` and your API key in `ANTHROPIC_API_KEY`, then run:

```bash
curl https://api.anthropic.com/v1/files/$FILE_ID \
    -X DELETE \
    -H 'anthropic-version: 2026-10-21' \
    -H "Authorization: Bearer $ANTHROPIC_API_KEY"
```

The command calls the Delete File endpoint of the Files API, which is listed in the Claude API's beta reference. The `-X DELETE` flag sets the HTTP method, the first `-H` sends the `anthropic-version` header, and the second passes your key as a bearer token. On success you get HTTP 200 with the deleted file's `id` and `"type": "file_deleted"`.